**Mid-stream decline: how it is charged under refusal fallbacks**

A mid-stream decline is a refusal that Claude Fable 5.2 issues after output has already begun. With the beta `fallbacks` parameter in the Messages API request, a fallback model then re-runs the request in the same call. Both stages appear in the cost. The declined stage is billed at normal rates, and the rescue is billed at the rates of the fallback model itself. This rule describes declines that happen mid-stream, not those that come before any output.